# The scvi-tools Skill in the Bio-Research Plugin

Anthropic's GitHub repository anthropics/knowledge-work-plugins contains a plugin called Bio-Research, and one of that plugin's analysis skills is named scvi-tools. The skill is defined in `bio-research/skills/scvi-tools/SKILL.md`. It gives guidance on deep learning-based single-cell analysis with the scvi-tools framework, which the skill calls "the leading framework for probabilistic models in single-cell genomics."

## Scope

The skill is intended for eight kinds of need. Data integration and batch correction use scVI or scANVI. ATAC-seq analysis uses PeakVI, CITE-seq multi-modal analysis uses totalVI, and multiome RNA+ATAC analysis uses MultiVI. Spatial transcriptomics deconvolution uses DestVI. Label transfer and reference mapping use scANVI or scArches, and RNA velocity uses veloVI. The eighth category is open-ended and covers any other deep learning-based single-cell method. The skill also applies when learning latent representations of single-cell data.

## Triggers

The description at the top of the skill file lists words whose mention acts as a trigger. Nine are names of models or methods: scVI, scANVI, totalVI, PeakVI, MultiVI, DestVI, veloVI, sysVI and scArches. The rest are concepts: variational autoencoder, VAE, batch correction, data integration, multi-modal, CITE-seq, multiome, reference mapping and latent space.

## Method of use

Five steps organize the work. The first is to identify the right workflow from the skill's model and workflow tables, and the second is to read the matching reference file for detailed steps and code. Third, the scripts in `scripts/` are used so that common code does not need rewriting. The last two steps apply when problems arise: `references/environment_setup.md` covers installation or GPU issues, and `references/troubleshooting.md` is the file to consult for debugging.